**Where to look when sessions wait for on-demand runners**

Sessions that stay queued in a Claude Code self-hosted environment (a public beta on Team and Enterprise plans) depend on the orchestrator, the process that starts runners on demand. If sessions have been waiting for 10 minutes, break down `claude_code_self_hosted_orchestrator_spawn_hooks_total` by result and then find runner workloads that fail to start; those are the steps for `ClaudeOrchestratorSessionsWaiting`. If waits are running long instead, begin by checking for a firing `ClaudeOrchestratorDisconnected` alert, then review the same spawn-hook counter by result together with `claude_code_self_hosted_orchestrator_spawn_hook_duration_seconds`; that sequence answers `ClaudeOrchestratorQueueWaitHigh`.